Season scheduling for a youth football league is one click for the organizer and dozens of lookups for the agent: pitches, referees, team clashes. The developer wants runs that pace themselves, stay near a known cost, and end with a usable draft.

Those wishes match the three situations that call for task budgets, a beta feature of the Claude API:

- Claude should self-regulate token spend on a long-horizon task.
- There is a predictable per-task cost or latency ceiling to enforce.
- The model should finish gracefully near the budget, summarizing findings or reporting progress.

The best fit is an agentic workflow like this one, where `claude-opus-5-6` makes multiple tool calls and decisions before finalizing its output and awaiting the next human response. The budget is advisory. A request sets `task_budget` inside `output_config`, such as `{"type": "tokens", "total": 100000}`, with the beta header `task-budgets-2026-03-13`.